**Folder, environment and organization tools in the Retool plugin for Claude**

The Retool plugin for Claude covers folders, environments and the organization with five tools, named on its Claude marketplace page:

```
retool_list_folders
retool_get_folder
retool_list_environments
retool_get_environment
retool_get_organization
```

Folders and environments each have a list tool and a get tool. The organization has one tool, and its verb is get.